**Q: Does "Building with Claude in Europe: Agent Fundamentals" get practical? I've built prototypes already and was told it includes demos and something on evaluation.**

You were told correctly. This on-demand webinar from Anthropic and Mesh-AI teaches the technical fundamentals of agent development through hands-on demos. On evaluation, it offers practical approaches for assessing agentic capabilities and for ensuring that your agents meet performance benchmarks. A further topic is how you can use Claude Agents in production, which is relevant to someone who has prototypes and is looking at the next step. Demos, assessment and production use all appear in the webinar's list of what viewers will learn.